Zoom's meeting summary endpoint, in the example response given by the Zoom plugin's AI Companion Integration guide, returns `meeting_uuid`, `meeting_id` and `meeting_topic`, followed by `meeting_start_time`, `meeting_end_time`, `summary_start_time` and `summary_end_time`. The generated text lives in a `summary_content` object with a `summary`, a `next_steps` list and a `keywords` list:

```javascript
"summary_content": {
  "summary": "The team discussed Q1 roadmap priorities...",
  "next_steps": [
    "John to finalize design specs by Friday",
    "Sarah to schedule customer interviews"
  ],
  "keywords": ["roadmap", "Q1", "design", "customers"]
}
```